Everyone in a customer education group has access to an AI assistant, yet each person only types one-off questions into it, and the director sees little change in how work gets done. Kate Hostetler, Senior Product Marketing Manager at Miro, described this as one of two adoption mistakes in Anthropic's Q&A on Claude Cowork. It is the opposite of overbuilding, where teams pile on automations without maintaining them. These teams never really customize Claude to the team. They use it "as a personal chatbot," she said, without the shared skills, projects, scheduled tasks and artifacts that make it powerful, "so they only ever see a fraction of the value." Her colleague Betty Woods showed what customization can look like: a Cowork project loaded with team strategy, and a scheduled task that suggests project table updates every Friday morning.